Tracking project activity in a data room from Claude lines up with two listed tools, `get_activity_logs` and `export_activity_logs`. Asking and answering questions has its own pair, `ask_question` and `answer_question`. All four are on the tool list of the Claude marketplace plugin that lets users search, manage and update their Ideals project from Claude, and that plugin is called Ideals.